**Batch creation refused even as our service account**

*Swapped the customer token for our operator service account, as advised. Creating a Message Batch still 403s. We're an org that may only bill customers. Workaround?*

No credential change will fix this. When Anthropic has limited an organization to billing customers through Claude Platform linked billing (beta), that organization can't use Message Batches on the Claude API. The create call returns `403 permission_error` with no error code.

The usual advice doesn't carry over. A request inside a batch can't bill a customer, and the normal fix of billing it to yourself is closed to a limited organization, which can't pay for requests. Send the work outside Message Batches as requests that your customer pays for, using `bill_to: "user_profile"` in `billing_policy` or the customer's access token.